Rafael, a construction site supervisor, has a safety briefing deck from Claude that is nearly right. One heading needs a different word, a photo is too small, and he wants a small table of emergency contacts. Describing each nudge in chat seems slower than doing it himself.

In Claude Slides he can edit a slide directly, the way he would in PowerPoint or Keynote. A click selects an item, a double-click on text lets him retype it, and dragging moves or resizes things.

The toolbar adds text, images, tables and shapes, so the contacts table comes from there. To change the heading's appearance, he selects it and looks at **Properties**, which shows the settings for the current selection, such as font and color. His edits save as he makes them.